# Design note: handling Get Project Tags responses in a reporting job

Our Python job builds a table with one row per project and one column per tag. Its data comes from Get Project Tags in the Claude Admin API (`GET /v1/organizations/apps/projects/{claude_project_id}/tags`), which is in beta for eligible Claude Enterprise organizations. The job parses the JSON body itself.

**Success shape.** A 200 response is a `BetaProjectTags` object made of `type` (fixed at `project_tags`), `claude_project_id` and `tags`. We store the ID as opaque text and use it as the row label.

**Columns and cells.** Names in `tags` are the `key` values of tag keys, so they match our column headings. Each string value is what the project has for that key, and it becomes the cell.

**Gaps and extras.** A key without a value doesn't appear in the map, so lookups must tolerate missing names. A project with no tags returns an empty object, which gives a blank row and isn't a failure. Archived keys do come back, so the job selects the columns that it wants.

```python
def to_row(body, columns):
    tags = body["tags"]
    row = {"project": body["claude_project_id"]}
    for key in columns:
        row[key] = tags.get(key, "")
    return row
```

**Failures.** The job logs the HTTP status together with `error.details.error_code` from the body when it's present. Two codes are specific to this endpoint: `cmek_key_disabled`, sent with status 400, and `sandbox_egress_restricted`, sent with status 403. General HTTP errors are possible as well, so the handler keeps a default branch for anything else.